**Q: I'm stuck with a hosted MCP server in Claude Code. First it was "connection refused", and once that cleared up the OAuth login started failing. What should I go through?**

For SSE (Server-Sent Events) servers, the hosted Model Context Protocol (MCP) type suited to cloud services and OAuth, the plugin-dev mcp-integration reference has a checklist for each problem.

When the connection is refused, check that the URL is correct and accessible, verify that the HTTPS certificate is valid, check network connectivity, and review firewall settings.

When OAuth fails, clear cached tokens, check the OAuth scopes, verify the redirect URLs, and re-authenticate. The OAuth list is the one that applies to your current failure.